Rogo is a finance research platform powered by Claude and listed on the Claude Marketplace. Its listing describes it as a thought partner designed specifically for finance and available via Claude, something a user works alongside. The tagline at the top of the listing reads "Work with an analyst who already knows the deal."